**`agent.multiagent` and pausing coordinators**

`agent.multiagent` (`Agent.Multiagent` in C# and Go) on a session shows whether a coordinator uses a given agent as a subagent. On a self-hosted Claude Managed Agents server, pausing that agent leaves the coordinator's session unpaused. Its sandbox can keep its access, and the subagent's calls can start or finish even at `paused`. Pause each coordinator whose sessions have the agent in this field. The list of the agent's sessions leaves those coordinator sessions out.